**Q: New analyst here! I was told I have to hand over a list of comparable companies before the S&P Global skill can do valuation on a Corp Dev tear sheet. Is that so?**

No, the list is optional. The S&P Global tear-sheet skill, in Anthropic's financial-services repository, uses your own comparable companies (comps) for the Corporate Development tear sheet if you provide them. Otherwise it tells Claude to use the competitors tool to identify 3-5 public peers and pull four measures for each:

- EV/Revenue (NTM)
- EV/EBITDA (NTM)
- Revenue growth %
- EBITDA margin %

EV is enterprise value, EBITDA is earnings before interest, taxes, depreciation and amortization, and NTM means next twelve months. Peer data is written to `/tmp/tear-sheet/peer-comps.csv`.